A new plugin for a Claude Enterprise organization lands in the library marketplace by default, and that marketplace is created the first time it is used. To send it to an organization-owned `manual` marketplace instead, add `marketplace_id` to the Plugins API request `POST /v1/organizations/plugins`. Text of up to 5,000 characters for claude.ai's version history, also returned on the version, goes in the optional `release_notes`. The plugin content, whether a single `.zip` or `.plugin` archive or a part per file, goes in `files[]`. The whole body is encoded as `multipart/form-data`.